**We never set up an Admin API key, and a phone was stolen this morning. Can I, as an owner, still sign that Claude Enterprise member out?**

Yes, without any key. Open claude.ai organization settings at https://claude.ai/admin-settings, go to the Members page, and use the **Sign out everywhere** action. It ends the same sessions, trusted devices, and OAuth tokens as the Admin API's beta endpoint `POST /v1/organizations/users/{user_id}/sign_out`, and it removes the same push-notification registrations.

One limit matters if the stolen phone is yours: owners can't use **Sign out everywhere** on their own account. In that case, sign out your own sessions from your account settings in claude.ai.